Settings > Usage, in Claude on the web or Claude Desktop, is where a member on a usage-based seat on an Enterprise plan views personal usage. The page is limited to that member's own activity and shows no one else's. This view belongs to usage-based seats: seat-based users get a different Settings > Usage page, as do users in organizations with FERPA or HIPAA protections.